**From a user's consent to Zoom API calls**

To get a token that lets it call the Zoom REST API for a particular person, an app first sends that person, after a click on "Connect to Zoom", to Zoom's authorization page:

```
https://zoom.us/oauth/authorize?response_type=code&client_id=XXX&redirect_uri=YYY&state=ZZZ
```

Once permission is granted, Zoom returns the browser to the app's callback URL with a `code` and the `state` value. The app trades the code for tokens, makes API calls with the access_token, and refreshes that token once it has expired. This sequence is the Authorization Code flow, or User OAuth, as described by the Zoom plugin in Anthropic's knowledge-work-plugins repository.